Claude Fable 5.2 accepts a plain mid-conversation `role: "system"` message on the Claude API without any beta. Betas come in only for extras: `clear_at`, which scopes a reminder to one turn, needs `mid-conversation-system-clear-at-2026-08-21`, and the tool-change blocks `tool_addition` and `tool_removal` need `mid-conversation-tool-changes-2026-07-01`. The turn-scoped form below requires its beta, while a message without `clear_at` or a tool-change block does not:

```json
{"role": "system", "clear_at": "next_user_message", "content": "..."}
```